Two brothers run a small leather workshop that sells belts and wallets on Etsy. The younger one has installed a plugin to help with keywords and listings, and he keeps looking through it for a place to link their store. He finds none and asks his brother whether he has missed something.

He is looking in the wrong place. With MakeBox for Etsy, a plugin in the Claude plugin marketplace for Etsy SEO, listing creation, keyword research and shop management, the store link is made elsewhere. The listing states it directly: "your Etsy shop is connected in MakeBox, never through this plugin."

The brothers therefore have two separate things to do. They connect their Etsy shop in MakeBox itself. After installing the plugin, they also sign in to MakeBox once; in Codex that means Settings, Plugins, MCPs, makebox, Authenticate.